**Decision guide: `chain`, `parallel` or `route`?**

The Claude Cookbook notebook "Basic workflows" (Anthropic, December 2024) offers three sample Python functions for combining several LLM calls. Any of them trades cost or latency for potentially improved task performance, so the first question is whether that trade suits the task. The functions demonstrate concepts and are not production code. Each makes its model calls through a helper named `llm_call`.

**One input needs several steps in order.** Use prompt chaining with `chain(input: str, prompts: list[str]) -> str`. It sets `result = input`, then runs `result = llm_call(f"{prompt}\nInput: {result}")` for each prompt, so one step's output feeds the next. It prints every step and returns the final result. Four prompts mean four sequential calls.

**Many independent inputs need the same instructions.** Use parallelization with `parallel(prompt: str, inputs: list[str], n_workers: int = 3) -> list[str]`. It submits `llm_call` with `f"{prompt}\nInput: {x}"` for every input `x` to a `ThreadPoolExecutor(max_workers=n_workers)`, with 3 workers unless told otherwise, and returns `[f.result() for f in futures]`.

**One input needs one of several specialized prompts.** Use routing with `route(input: str, routes: dict[str, str]) -> str`, where `routes` maps route names to prompts. It makes two calls. A classification call picks a name from `list(routes.keys())`, and then `llm_call(f"{selected_prompt}\nInput: {input}")` runs with `selected_prompt = routes[route_key]`.

| Function | Prompts | Inputs | LLM calls |
|:--|:--|:--|:--|
| `chain` | A list, all used in order | One | One per prompt |
| `parallel` | One | A list | One per input |
| `route` | A dictionary, one chosen | One | Two |